**RAG over a large document collection with Claude and LlamaIndex**

A developer who needs retrieval-augmented generation (RAG) across many documents can split the work into two levels. On the lower level, one ReAct agent is responsible for each document and answers by calling tools over that document. On the upper level, a retriever decides which of those agents should receive a given question. This arrangement is the DocumentAgents concept, and the Claude Cookbook demonstrates it in Python with LlamaIndex and Claude in Ravi Theja's recipe "Multi-document agents", dated March 2, 2024.